An IT consultant with a few employees sees that next month's income roughly covers next month's bills and wonders whether that means he is safe. The worked example for the cash-flow-snapshot skill in Anthropic's Small Business plugin uses sample data to show why a monthly total can mislead.

Its 0–30 day window expects USD 22,600 in and USD 22,000 out, a net of +USD 600. The order of events inside the window is the problem. The USD 22,000 payroll hits April 15, and the two customer payments that make up the inflows are not expected until April 28 and 29. The example therefore flags a shortfall risk of up to USD 22,000, the size of the whole payroll, even though the window's expected net is slightly positive.